So that findings are acted on by the people closest to the work, Claude Enterprise gives owners a way to delegate reporting. A team lead who isn't an admin can be allowed by an owner to run reports, and that permission covers the lead's own groups. The reports concerned are smart reports, announced as generally available by Anthropic on October 28, 2026, which analyze how a team uses Claude.